`retry-after` is always `1` on a 429 that comes from the second request budget of the Compliance API's remote session endpoints, which serve sessions run in the cloud. The value is a minimum wait and does not give the time at which that budget resets. Any `anthropic-ratelimit-*` headers on the same response describe the parent organization's shared limit rather than the second budget. If the 429 repeats after the wait, the client backs off exponentially.